The Coralogix plugin for Claude, used to explore and debug Coralogix observability data, lists 16 tools on its Claude marketplace page. In the order given there, they are:

```
get_alert_event_details_v1
read_dataprime_intro_docs_v1
get_logs_v1
get_traces_v1
get_schemas_v1
list_incidents_v1
get_incident_details_v1
metrics__list_v1
metrics__metric_details_v1
metrics__range_query_v1
read_metrics_guidelines_v1
read_rum_log_intro_docs_v1
read_rum_sdk_docs_v1
get_datetime
manage_alerts
manage_parsing_rules
```

Thirteen of these names end in `_v1`. The three that do not are the last on the list: `get_datetime`, `manage_alerts` and `manage_parsing_rules`.